**Q: What does a normal CLAUDE.md for Claude Code look like? An example would help.**

CLAUDE.md is the Markdown file in your project root that Claude Code reads at the start of each session. A typical one has three short sections: what the project is, which commands to run, and how the code should be written. This one is for a Next.js app:

```markdown
# Project

This is a Next.js 15 app using the App Router, Tailwind, and Drizzle ORM.

# Commands
- Dev server: `pnpm dev`
- Run tests: `pnpm test`
- Lint: `pnpm lint`

# Code Style
- Use 2-space indentation
- Prefer named exports
- All API routes go in app/api/
- Use server actions instead of API routes where possible
```

Replace the stack, commands and style rules with those of your own project.